No client library is installed on the locked-down build machine at a parking-payments firm, so an engineer will connect the company's Google Cloud bucket using plain HTTP commands. He has to spell out each header himself.

The task is customer-owned storage under Enterprise Frontier Safeguards (EFS), a beta feature that puts a workspace's Sealed Safety Data in the customer's own bucket. Each cURL request to the Admin API for Google Cloud Storage setup carries three headers:

```bash
-H "anthropic-version: 2026-10-21" \
-H "anthropic-beta: efs-2026-10-01" \
-H "authorization: Bearer $ANTHROPIC_AUTH_TOKEN"
```

The variable `$ANTHROPIC_AUTH_TOKEN` holds an access token with the `org:admin` scope, and the account it belongs to must have the admin role. Because the token is short-lived, a 401 response means he should obtain a new one.